A developer asked to write the service that evaluates Claude prompts for a Claude Enterprise organization has several topics to cover. The service, known as the AI security server, reads incoming requests and returns verdicts, so both the request schema and the verdict schema matter. It verifies signatures to establish that Anthropic sent a request. Operational semantics and integration patterns complete the list. Taken together, this work is what developing an Inference hooks integration means.